**`X-Api-Key` in a PHP middleware for gateway setups**

`X-Api-Key` can be added by a middleware when a PHP application must send both a gateway token and an API key for the Claude API behind that gateway. The PHP SDK release for API version `2026-10-21` rejects `apiKey` and `authToken` together on `Anthropic\Client`, so the constructor gets only the token and the middleware supplies the key. The gateway should remove its `Authorization` header before forwarding, because the Claude API expects one credential for each request.

```php
// Token only; a middleware adds the X-Api-Key header
$client = new Client(authToken: $token);
```